**Q: How do I separate code from explanation when Claude returns both in one reply?**

The Claude Cookbook recipe "Using Haiku as a sub-agent" (March 13, 2024) handles this with tags: you tell Claude how to mark the code, then you search for the markers. Its prompt to Claude Opus 5.5 (`claude-opus-5-5`) includes this instruction:

```text
Also, please generate Python code using the matplotlib library to accompany your response. Enclose the code within <code> tags.
```

The Python script then looks in the response text for the opening `<code>` tag and the closing `</code>` tag. Whatever sits between them is treated as code, and the text before the opening tag is treated as prose. Both tags have to be present for any code to be extracted.